A theater's subtitle generator has a Python worker and a TypeScript web server, and both fill in every authentication field they find when creating a Claude API client. After the upgrade to API version `2026-10-21`, some venues' deployments stop with an exception while others run normally.

The failing ones supply two real credentials. The Python `anthropic` SDK v2 raises `ValueError` for that, and the TypeScript `@anthropic-ai/sdk` v1 throws `TypeError`. The check covers the constructor and also any single `copy()` or `with_options()` call in Python, or `withOptions()` call in TypeScript.

The working deployments leave the second field empty, and empty values are not counted: `None` in Python, `null` and `undefined` in TypeScript.

```python
Anthropic(api_key=key, auth_token=None)   # accepted: one credential
Anthropic(api_key=key, auth_token=token)  # raises ValueError
```

The fix is to leave at most one field filled in each venue's settings.